A support ticket lands on Tomasz's desk at a university IT office. It quotes a role identifier from the department's Claude organization and asks what that role is. He has no interest in scanning every role; he wants just this one.

Get RBAC Role, part of the Claude API's beta organization endpoints, retrieves one RBAC Role by its ID. Tomasz sends a GET request and puts the identifier from the ticket in place of the `{rbac_role_id}` path parameter:

```
GET /v1/organizations/rbac_roles/{rbac_role_id}
```

The ID in the path is what narrows the request to one role. Without it, the shorter path `GET /v1/organizations/rbac_roles` is the List RBAC Roles endpoint, which lists the roles across the organization instead.